**Q: I found a bug report saying the API rejects a certain input, and I want to mention that in an error message in anthropic-sdk-rust. I assume the report alone isn't enough to go on?**

Correct, it isn't enough. The CLAUDE.md of anthropic-sdk-rust requires you to check a claim such as "the API rejects X" against the official API docs before you write it down. That applies in three places: a comment, an error message and a pull request. A bug report doesn't count as a source for such a claim, and neither does a third-party page. Confirm the behavior in the official API docs first, and then write the message.